**Q: I've always called the Claude API with `curl`, and I'm tired of escaping quotes in JSON bodies. Is the `ant` CLI just the same thing with a different name?**

No, building request bodies is one of the places where `ant`, the Anthropic CLI, differs from `curl`. You don't hand-write JSON. A body comes either from typed flags on the subcommand or from YAML that you pass on stdin. When part of the request already lives in a file, the `@path` syntax inlines that file's contents. `@path` works in two places: inside bodies sent on stdin and inside structured flag values. A long piece of text can therefore stay in its own file and be referenced by path instead of pasted and escaped.